**People keep saying "progressive disclosure" about Agent Skills. What does that mean for how I write `SKILL.md`?**

It means treating `SKILL.md` as an overview that sends Claude to detailed material when a task calls for it. Picture the table of contents at the front of an onboarding guide: it shows what exists and where to find it. Loading happens in stages. Claude gets each Skill's name and description at startup, reads `SKILL.md` when the Skill becomes relevant, and opens further files only as needed. A PDF Skill might therefore hold a quick start in `SKILL.md` and point to `./reference.md` for advanced features and `./forms.md` for form filling.